A plan limit that drains faster during browser tasks than during ordinary chats has a simple explanation: browser interactions are more compute-intensive. Tasks that keep going for a long time can take an even larger share of the usage allocation. This consumption comes from Claude in Chrome, whose activity is counted against the very limits a subscriber has for Claude or Claude Code.